Unified Claude work that goes beyond a Team plan member's seat allowance is billed at standard rates if the organization has turned on usage credits. That billing runs up to any organization-wide spend limit set in Organization settings > Usage. Anthropic also notes that per-member limits are available for some organizations. Unified Claude is the experience that brings chat and Claude Cowork into one conversation.